# Annotated file: the quickstart's docker-compose.yaml

The `/create-docker-mcp-tunnel` command in anthropics/claude-plugins-official writes this Compose file for an Anthropic MCP tunnel, which connects Claude to a private MCP server without opening inbound ports. It defines mcp-proxy, Anthropic's proxy, and cloudflared, the tunnel agent.

```yaml
services:
  mcp-proxy:
    image: us-docker.pkg.dev/anthropic-public-registry/images/mcp-proxy@sha256:6b9adedbf2763143ec72f106ecaf0ce7fd3294e89b208f54a1db97a33d14c5ba
    command: ["-config", "/etc/mcp-proxy/config.yaml"]
    volumes:
      - ./config/mcp-proxy.yaml:/etc/mcp-proxy/config.yaml:ro
      - ./data:/data:ro
    restart: unless-stopped

  cloudflared:
    image: cloudflare/cloudflared@sha256:6b599ca3e974349ead3286d178da61d291961182ec3fe9c505e1dd02c8ac31b0
    command: tunnel --no-autoupdate run --url http://localhost:8080
    environment:
      - TUNNEL_TOKEN
    network_mode: "service:mcp-proxy"
    restart: unless-stopped
```

**The `image` lines.** Both images are pinned by digest, the `@sha256:` value after the name.

**The proxy's `command` and `volumes`.** The `-config` argument points to `/etc/mcp-proxy/config.yaml`, where the local `config/mcp-proxy.yaml` is mounted. That file and the `./data` directory, which holds the TLS certificate and key, are both mounted read-only.

**`--url http://localhost:8080`.** This flag is required in the manual-credentials flow that the command uses. No ingress rules are pushed server-side, so cloudflared without the flag returns 503 for every request.

**`network_mode: "service:mcp-proxy"`.** The agent joins the proxy's network namespace, which is why `localhost:8080` reaches the proxy.

**`TUNNEL_TOKEN` with no value.** Compose passes the variable through from `.env`, so the secret that authenticates the outbound connection is not written in this file.

**What the file leaves out.** The quickstart is deliberately minimal because its purpose is fast local testing. A hardened single-host deployment would add a non-root user, a read-only root filesystem, `cap_drop: ALL` and `no-new-privileges`, and for that the command directs users to the "Deploy with Docker Compose" documentation.